**`Source` and `Title`: the labels on a Go search result**

`Source` and `Title` are two string fields of `anthropic.SearchResultBlockParam`, the Anthropic Go SDK struct for the Claude API's `search_result` block (developer-retrieved text sent for cited answers). `Source` records where the text came from, such as `"https://docs.example.com/auth"`. `Title` gives the text a name, such as `"Authentication"`. Neither holds the passage itself, which goes in `Content`.

```go
&anthropic.SearchResultBlockParam{
    Source:    "https://docs.example.com/auth",
    Title:     "Authentication",
    Content:   []anthropic.TextBlockParam{{Text: "Send the API key in the Authorization header."}},
    Citations: anthropic.CitationsConfigParam{Enabled: anthropic.Bool(true)},
}
```